Each thread in a community-theatre production planner starts with a generated message: cast list, rehearsal dates and a pasted notes file. A redesign changes the layout, and the code rebuilds that first message on every request.

For threads already running on the Claude API, the opening message should go out exactly as last sent, just like `system` and `tools`. Preserved thinking's prefix check needs everything before a replayed `thinking` block to be unchanged.

Moving a file out of the opening message, or out of `system`, is the exception. That edit invalidates all the conversation's earlier thinking; a 400 in `"error"` mode was observed on the Claude API on 2026-12-16. To make the move, the planner relocates the text and deletes all earlier `thinking` and `redacted_thinking` blocks, once and between tool rounds, and records the strip so the blocks are not resent.